**Q: I've worked in this field for years, and I disagree with how Claude grouped a few papers on its literature map. Should I assume it's the more objective one and defer?**

No. The clusters in Claude's literature map are Claude's interpretation, one reading of the debate, and they are meant to be checked against your own understanding. Where the map matches your sense of the field, you have confirmed something. A disagreement means one of two things: you were wrong and Claude's read is sharper, or your view is sharper than Claude's. The second case is an insight you can write up, and it is often where your own argument starts to take shape. Tell Claude what you would change and the map adjusts.